**Prompts appear in Office agents spans, assistant replies do not**

Text that a user types as a prompt, the inputs and outputs of tools, document URLs, and filenames all reach the organization unredacted and unfiltered as span attributes, and the organization owns them. What Claude wrote back is absent, since assistant response text isn't part of the emitted spans. This is how telemetry behaves when a Claude Enterprise organization or a direct-provider deployment (Amazon Bedrock, Google Vertex AI, or a gateway) configures a custom OpenTelemetry collector for Office agents, Claude's add-in for Microsoft Office.